**Q: Our Go service and a small Ruby worker both request JSON from Claude Sonnet 4.5 through `output_format`. What should they send to Claude Sonnet 5.6?**

Take the value that you pass in `output_format` and put it in `output_config.format`. The old parameter is deprecated, and on Claude Sonnet 5.6 it fails with a 400 error unless the request carries the `structured-outputs-2025-11-13` beta header. Code coming from Claude Haiku 4.5 needs the same change.

The field's spelling depends on the SDK language:

- **Go and C#:** `OutputConfig.Format`
- **Ruby:** `output_config.format_`, with a trailing underscore
- **Java and PHP:** `outputConfig.format`

So your Go service sets `OutputConfig.Format`, and the Ruby worker sets `output_config.format_`.